Someone who wanted to learn which service accounts and people can act in your Anthropic organization could read it from a record that contains no organization secrets. The same record lists federation issuers and rules, encryption key identifiers, the header names and endpoint URLs of OpenTelemetry destinations, and the layout of workspaces and service accounts. That record is the Terraform state kept for organization resources by the Anthropic Terraform provider, which is in beta, and Terraform stores it in plain text.